**New to caching: is a warm-up pointless if I use extended thinking?**

*I learned that the Claude API won't let me send `thinking.type: "enabled"` with `max_tokens: 0`. Should I give up on warming the prompt cache before my first user shows up?*

Test it before deciding. Whether the unmatched pre-warm helps depends on where the model renders the thinking configuration within the prompt, and Anthropic's docs don't state that position model by model. This concerns the models that accept extended thinking: Claude 4.6 and earlier, plus Claude Mythos Preview.

Send the `max_tokens: 0` pre-warm without extended thinking, then make your first real request and inspect `cache_read_input_tokens`, the count of input tokens read from the cache. It shows whether that request hit the entry your pre-warm wrote.